For Claude to use Claude Tag bundles in a Claude Tag session that runs on your own infrastructure, one extra component must be in place. The session itself can run in a Claude Code self-hosted environment (public beta, Team and Enterprise), but bundles work there through a single route. That route is the self-hosted Agent Proxy, a public beta proxy hosted in your network, which attaches saved credentials to session requests and reports request details to Anthropic.